# Search terms for a multi-language repository moving to Claude API version `2026-10-21`

A text search finds several of the edits that the Claude API SDK releases for API version `2026-10-21` require. This list covers five patterns and is not the whole migration.

**`getBaseUrl(` in Java.** The method is removed from both `AnthropicBackend` and `FoundryBackend`. Change each call to `baseUrl()`. For `AnthropicBackend`, the returned value is the same as before.

**`.baseUrl(` on an `HttpRequest` builder in Java.** Look at the argument. The overload that took an `Optional<String>` no longer exists, and `baseUrl(String)` has stopped accepting `null`. Pass an actual URL string. Where the hit is the getter `HttpRequest.baseUrl()`, the type is still `String` and the result is never `null`.

**`putHeader("anthropic-version"` in Java.** An interceptor, meaning code that rewrites a request before it is sent, should now override the version this way, since `putHeader` adds a second value:

```java
request.toBuilder().replaceHeaders("anthropic-version", version).build();
```

**`DEFAULT_VERSION` in Ruby.** `Anthropic::VertexClient::DEFAULT_VERSION` and `Anthropic::BedrockClient::DEFAULT_VERSION` are both removed, so any line that names either constant has to change.

**`AllowedCaller::` and other enum names in PHP.** Leave hits alone when they pass a case as an argument. Edit the ones that compare a case with a property read back from an object you built, because PHP SDK v1 stores the case's value:

```php
$tool = CodeExecutionTool20250825::with(allowedCallers: [AllowedCaller::DIRECT]);
in_array(AllowedCaller::DIRECT->value, $tool->allowedCallers, true);
```